**Okay, I called the Claude API to list my org's rate limits, but where are the actual numbers? I was looking for a field named something like `rpm`.**

The numbers live in each entry's `limits` field. In the response of `GET /v1/organizations/rate_limits` (beta organization API), `limits` is an array of `BetaOrganizationRateLimitValue` objects. Each object pairs a `type` string, naming the limiter, with a numeric `value`, which is the limit configured for that limiter type. Two examples of `type` are `requests_per_minute` and `input_tokens_per_minute_cache_aware`. To find a group's requests-per-minute figure, look through its `limits` array for the object whose `type` is `requests_per_minute` and read its `value`.